Retrieving items from the Things task manager within Claude Desktop is handled by tools whose names start with `get_`. Seven of them are `get_inbox`, `get_today`, `get_upcoming`, `get_anytime`, `get_someday`, `get_logbook` and `get_trash`. All seven come with Things (AppleScript), the extension in the Claude marketplace that links Claude Desktop to Things by means of AppleScript automation.